The Adspirer plugin, listed in the Claude marketplace for managing Google Ads, Meta Ads, TikTok Ads and LinkedIn Ads campaigns, connects to a user's advertising accounts via OAuth 2.1 authentication. That connection goes through the user's Adspirer account, which serves as the link between the plugin and the advertising accounts it manages.